**When Claude's Messages API first appeared on Amazon Bedrock, whose infrastructure ran it, and how did people get in?**

It ran on AWS-managed infrastructure with zero operator access. The Claude in Amazon Bedrock (`bedrock-mantle`) endpoint at `/anthropic/v1/messages` entered research preview on April 7, 2026, using the same request shape as the first-party Claude API. During that preview it was available in `us-east-1`, and customers requested access by contacting their Anthropic account executive.

Those entry terms were short-lived. On April 16, 2026, Claude in Amazon Bedrock opened to all Amazon Bedrock customers, with Claude Opus 4.7 and Claude Haiku 4.5 available self-serve from the Bedrock console in 27 AWS regions.